**Is it a bug if a tool argument from Claude Haiku 5.5 ends in `\n`? I thought tool inputs came through with no trailing newline.**

It isn't a bug. Claude 4.5 and later models, Claude Haiku 5.5 among them, keep trailing newlines in the string parameters of tool calls. This matters for Messages API code migrating from Claude Haiku 3.5 or Claude Haiku 3 that matches those strings exactly, and such code has to allow for the newline. One way in Python, where `value` is the string parameter from the tool call:

```python
allowed = {"start", "stop"}
if value.rstrip("\n") in allowed:
    print("matched")
```

A plain `value in allowed` test would miss `"start\n"`.